**How long a Claude model tends to stay around**

A graduate student is starting a three-year thesis and has found a Claude model whose way of questioning his arguments suits him. He is planning as if that same model will be his sounding board through to the defense.

He should plan around the Claude model lifecycle, the path a model follows from release to deprecation and then retirement. Historically, Anthropic has deprecated most of its models around a year after their initial release. That figure describes a past pattern covering most models, not a fixed date for any single one. Anthropic recommends that users keep a general awareness of this lifecycle when relating to models.

If the pattern holds, the student will probably change models during the thesis. Keeping his preferences as custom instructions in a Claude project can help each later model adapt to him.